A multi-tenant helpdesk product tags each agent session with the customer's account. It creates the session first and attaches the tag in a follow-up update once the customer signs in. On the company's self-hosted Claude Managed Agents server, that update returns a `400` error.

The server is configured to forward certain session metadata keys to get short-lived gateway tokens, and the account tag is one of them. Forwarded session metadata can't change after creation. An update that adds, changes, or removes a forwarded key returns `400`.

The developer reorders the flow so that the customer signs in first and the account key is set when the session is created. This rule holds for servers that forward metadata keys for gateway tokens, and it covers the keys that are forwarded.